A chat feature or a brief tool task on Claude Haiku 5.5 usually wants speed and a small bill, and so do simple requests arriving in large numbers. The cheapest, fastest setting serves them. Be careful about handing the same setting a long agent prompt, where Claude Haiku 5.5 more often ends before finishing, leaves out a search or passes over a check. That setting is `low`, sent in the Messages API as `output_config.effort`.